**Can I paste my Messages API web fetch definition into a Managed Agents agent?**

*We have a working web fetch server tool on the Messages API with `citations`, `cache_control` and a 90-host allow-list. Copy and paste?*

Not unchanged. Claude Managed Agents uses the same `allowed_domains` and `blocked_domains` field names, but you set them once on the agent, in the tool's `configs` entry of `agent_toolset_20260401`, instead of on every request. Your definition needs three edits. Each list is capped at 64 entries, so 90 hosts won't fit. `web_fetch` domains cannot carry a path. The Managed Agents web tools also have no `max_uses`, `citations` or `cache_control`, so drop those fields.

```json
{
  "type": "agent_toolset_20260401",
  "configs": [
    {
      "type": "web_fetch",
      "name": "web_fetch",
      "enabled": true,
      "allowed_domains": ["docs.example.com", "arxiv.org"]
    }
  ]
}
```